**Q: I saw something called Open Targets while browsing plugins for Claude. What is it for?**

Open Targets is a plugin listed in the Claude marketplace, at claude.com/marketplace/plugins/open-targets. Its listing sums it up in one line: "Drug target discovery and prioritisation platform." The subject, then, is drug targets, and the two activities named are discovering them and deciding which ones deserve priority. The listing goes on to describe the Open Targets Platform as a tool that supports the systematic identification and prioritisation of potential therapeutic drug targets, and it says the platform draws on publicly available datasets to do so.